**Q: My local MCP server's config names its data file with a relative path, and since updating Claude Desktop it can't find the file. What directory does the server start in?**

A fixed one. Claude Desktop v18.19841.1 (2026-12-01) changed the local MCP (Model Context Protocol) servers that the app starts so that they begin in a set folder for each platform:

* Linux: the home folder
* macOS: `/`
* Windows, MSIX installs: `System32`
* Windows, other installs: Claude's program folder

The change covers servers that an administrator provides as well as your own, and it applies to most desktop extensions too. Replace the relative path with a full path, and do the same for every file that the server's configuration names.